CrowdStrike Charlotte AI is powered by Claude, and its Claude Marketplace listing says that it brings advanced reasoning to complex investigations. The listing describes this as "pairing autonomous intelligence with the battle-tested judgment of an experienced responder." It also states what the product's answers are based on: each one stays grounded in the customer's own telemetry, detections and security policies.